**Review questions for a differentiated math lesson**

A reviewer can put these questions to a draft produced under the math rules of `k12-lesson-differentiation`, an Anthropic skill in the anthropics/k12-teacher-skills repository that adapts a lesson into three tiers.

**Does a worksheet contain anything meant for the teacher?** If `worksheet_group_a`, `worksheet_group_b` or `worksheet_group_c` shows teacher notes, look-fors or rationale, that material must come off, since the skill excludes all three from worksheets.

**Was any problem typed out again?** Each problem should be pulled singly from the common `shared` data, where N is the problem number, with a workspace block following:

```json
{"type": "from_shared", "key": "tN", "label": "N"}
```

Re-typing is not allowed, because problem text has to be identical on all three tiers.

**Is there an answer box under a problem?** It should be removed. Space to work is supplied automatically after every problem.

**Are the basic fields of `differentiation.json` right?** The value of `shared.subject` should be `"Mathematics"`. The CCSS-M (Common Core State Standards for Mathematics) standard should appear verbatim in `shared.standard_code` and `shared.standard_text`. The shared problem context or hook belongs in `shared.anchor_task`.

**Did any wording come from Illustrative Mathematics (IM)?** The skill's copyright rule bars verbatim reproduction of IM student-facing text. Where a problem context, an activity narrative or a cool-down prompt comes from IM materials, Claude must rewrite it as original content.